**Marketplace, memory, and text settings in the console's Claude Code JSON**

`blockedMarketplaces` applies from the JSON on the Enterprise Admin Console's **Claude Code** page as a list of marketplace sources, and an entry that gives only a name blocks nothing. `companyAnnouncements` applies as a list of text. Three more settings require Claude Code 2.1.359 or later: `strictKnownMarketplaces` as a list of marketplace sources, `autoMemoryEnabled` when it's `false`, and `claudeMd` as text.

```json
{
  "autoMemoryEnabled": false,
  "companyAnnouncements": ["Welcome to Claude Code."]
}
```